**Q: What does Respiro actually do?**

Respiro, an iOS app created by Kostiantyn Vlasenko, is described in Anthropic's May 1, 2026 profile as a tool for science-backed stress management. It detects stress signals from a user's personal devices in real time and then steps in with a guided mindful breathing exercise at the moment the exercise is needed most. Box breathing is one example. Vlasenko said that fifteen minutes before his interview call he was nervous without noticing it, and the app alerted him: "Mate, you can just go and do a short box breathing session. Box breathing has previously helped you de-stress."